**When Claude in Slack works on your own account**

For Claude to run in Slack on your own claude.ai account, with the personal connectors you set up there, message `@Claude` privately after connecting your Claude account. That is how Claude Tag handles a one-to-one direct message. Channels and group DMs behave differently, because Claude uses its own service accounts in those. The option may be unavailable if an Owner has disabled direct messages, a setting that covers the entire organization.